**Troubleshooting: auto mode errors and unfamiliar messages after updating to Claude Code 2.1.337**

These entries cover behavior that Claude Code changed in version 2.1.337 (December 4, 2026). Auto mode is the permission mode in which a safety check examines Claude's actions.

**Symptom: a `claude -p` or SDK run ends with `is_error: true` and exit code 1.**
One possible cause is that auto mode could not check an action. The release made `claude -p` and SDK runs end this way in that case. To opt out, set the environment variable:

```
CLAUDE_CODE_DISABLE_UNCHECKED_ACTIONS_ERROR=1
```

**Symptom: the safety check does not work behind a gateway, on a cloud provider or on a self-hosted runner.**
Read Claude's reply or the session's error. In these three environments, 2.1.337 improved auto mode so that, when the safety check is refused or may be blocked, Claude or the session's error says so and says who can fix it.

**Symptom: lines in the conversation begin with ∷.**
The mark is intended. Most warnings, errors and notices were changed to start with ∷ so that they are easier to tell apart from Claude's replies. The change covered most such messages, so a line without the mark is not certain to be a reply.

**Symptom: after compaction, Claude loses track of the MCP tools it was using.**
Check your version with `claude --version`. Version 2.1.337 improved MCP tool calls after compaction for sessions on third-party providers and for sessions with telemetry or feature flags turned off. With the improvement, Claude knew which tools it had loaded and could load them again.